A colon in the database username is enough to keep a self-hosted Claude Managed Agents server from starting after an upgrade, whatever the earlier release was. A misplaced password has the same effect, including `password=` tucked inside some other value. Three locations are allowed: following the username in a URL, the `password` key, and the `PGPASSWORD` variable. Strings in `key=value` form also need single quotes around the password whenever a further key follows `password` or `sslpassword`, with a backslash placed before any quote or backslash that the password contains.